An operations developer at a hospital-supply distributor had a sync job that collected the company's Claude Tag Bundles. To decide when to stop, it guessed: if a batch looked smaller than expected, it assumed there was nothing left.

The Claude API gives an explicit signal instead. The response of the beta List Bundles endpoint, `GET /v1/organizations/claude_tag/bundles`, has two fields. The first, `data`, is an array of `BetaClaudeTagBundle` objects, the Bundles on the current page, newest first. The second, `next_page`, is a string cursor for the following page, and it is null on the last page.

She rewrote the loop around those two fields. It appends everything in `data` to her records and then checks `next_page`. A string means another request, with that value sent as the `page` query parameter. Null means the job is finished.